One token showed up in the pod without anyone asking for it, so the maintainer of a hardware store's product Q&A bot on Amazon EKS expects the token for Claude to show up the same way.

The automatic token comes from the EKS pod identity webhook. When the webhook detects the `eks.amazonaws.com/role-arn` annotation on a ServiceAccount, it projects a token with `aud: sts.amazonaws.com` and exposes the path as `AWS_WEB_IDENTITY_TOKEN_FILE`:

```yaml
apiVersion: v1
kind: ServiceAccount
metadata:
  name: inference-worker
  namespace: inference
  annotations:
    eks.amazonaws.com/role-arn: arn:aws:iam::123456789012:role/inference-worker
```

That token serves AWS role assumption. Workload Identity Federation (WIF), which exchanges a pod's identity token for Claude API access, needs a token with the audience `https://api.anthropic.com`, and the annotation does not produce it. The maintainer adds it to the Pod spec as a projected volume with a `serviceAccountToken` source set to `audience: https://api.anthropic.com`, mounted at a dedicated path.